**One function that returns Claude's whole answer**

*I'd love a Python helper where I pass a prompt and get back a single string, even if the reply overflows the token limit. Anything compact?*

This one calls the Claude Messages API at most three times by default:

```python
def get_complete_response(client, prompt, max_attempts=3):
    messages = [{"role": "user", "content": prompt}]
    full_response = ""

    for _ in range(max_attempts):
        response = client.messages.create(
            model="claude-opus-5-6", messages=messages, max_tokens=4096
        )
        full_response += next(
            (block.text for block in response.content if block.type == "text"), ""
        )
        if response.stop_reason != "max_tokens":
            break
        messages = [
            {"role": "user", "content": prompt},
            {"role": "assistant", "content": full_response},
            {"role": "user", "content": "Please continue from where you left off."},
        ]

    return full_response
```

The `for` loop bounds the attempts, each request allows 4096 tokens, and any stop reason other than `max_tokens` ends the loop. If your requests enable Resumable Messages (beta), resume the turn instead, since this helper can lose text there.